**Google Drive, Calendar, and Gmail with a Claude Tag federated connection**

The Google Drive, Calendar, and Gmail APIs are examples of Google APIs that need an OAuth scope of their own, and a connection made through Claude Tag's federated agent access can't reach them. They answer 403 for insufficient scopes regardless of what IAM allows, since the federated exchange always requests the `https://www.googleapis.com/auth/cloud-platform` scope. Connect these services another way. When a channel receives both that other connection and the federated connection, keep the two from covering the same host.